The redakcja skill, included in the Lawtern plugin for Claude, carries out linguistic, stylistic and formal editing of Polish legal texts according to Lawtern's editing rules. Documents it handles include contracts, settlements, terms and regulations, clauses, pleadings, letters to ZUS, to offices and to other authorities, and opinions. The plugin's marketplace listing says that answers are informational and do not constitute legal advice.